**Reading tag keys and their values in the Claude API's Apps endpoints**

The Claude API's beta organization reference has a group of endpoints titled Apps, documented at platform.claude.com/docs/en/api/beta/organization/apps. Every path in the group begins with `/v1/organizations/apps`, and the endpoints deal with three things: project tag keys, the values on a tag key's list, and the tags on a project. A tag key belongs to the organization and has a list of values, while a project's tags hold values for keys.

Three of the endpoints read tag keys and their lists, all with the GET method:

```
GET /v1/organizations/apps/project_tag_keys
GET /v1/organizations/apps/project_tag_keys/{project_tag_key_id}
GET /v1/organizations/apps/project_tag_keys/{project_tag_key_id}/values
```

The first, List Project Tag Keys, returns the tag keys of the organization, newest first. The second, Get Project Tag Key, takes a `project_tag_key_id` in the path and retrieves that single key. Archiving does not put a key out of its reach, since the endpoint retrieves a tag key archived or not. The third, List Project Tag Values, adds `/values` to the key's path and returns the values on that key's list.

The two list endpoints sort their results by different rules. Tag keys are arranged by recency, with the newest at the top. Values are arranged by their lower-case form, so capitalization does not decide a value's position. A list holding `Gamma`, `beta` and `Alpha`, for example, is ordered by comparing `gamma`, `beta` and `alpha`, which gives `Alpha`, `beta`, `Gamma`.